**Claude with Amazon Bedrock and Claude on Google Cloud**

"Claude with Amazon Bedrock" and "Claude on Google Cloud" are two Claude Academy courses on using Claude with cloud providers. The Amazon Bedrock course has 65 lessons and 8 quizzes. The Google Cloud course has 66 lessons and 9 quizzes. Both are listed under "Learn more" on Claude Academy's page for Claude Platform, Anthropic's offering for building Claude into products.